**HTTP 400 when editing a federation issuer**

An HTTP 400 response to an attempt to change a federation issuer in the Claude API can mean that the issuer has been archived. Federation issuers are the external OIDC identity providers that an organization trusts for the jwt-bearer grant, and archived ones are closed to updates. An organization that needs different settings has to create a new issuer instead. The endpoint enforcing this rule is Update Federation Issuer, which handles POST requests to `/v1/organizations/federation_issuers/{federation_issuer_id}`.